**Code review: a custom tool definition and its event handling**

The change under review adds a permission policy to a custom tool in a Claude Managed Agents (beta) agent that uses `claude-opus-5-6` through the Python SDK. Custom tools are executed by the application, not the server.

```python
tool = {
    "type": "custom",
    "name": "add_ticket_note",
    "description": "Ticket helper.",
    "input_schema": {
        "type": "object",
        "properties": {
            "ticket_id": {"type": "string", "description": "The ticket ID"},
            "note": {"type": "string", "description": "The text of the note"},
        },
        "required": ["ticket_id", "note"],
    },
    "permission_policy": {"type": "auto"},
}
```

**Placement: approved.** A custom tool takes `permission_policy` directly in its definition, which then goes in the `tools` list passed to `client.beta.agents.create`.

**Description: change requested.** "Ticket helper." does not say what the tool modifies. When the policy is `auto`, the server evaluates each call and depends on the name and description to do so. Suggested text: "Add an internal note to one support ticket and return the note ID."

**Executor: blocking.** The author notes that the application runs the tool for every `agent.custom_tool_use` event it receives. With a policy set, that can execute calls that were denied or that have not yet been approved. Branch on the event's `evaluated_permission` before merging. Upgrade to the latest SDK version as well, because tool runners and environment workers from older versions can execute denied calls too.

**Audit logging: change requested.** According to the author, the logger throws when `evaluation.type` (the policy that produced the outcome) or `reason_code` is outside a fixed list. A client should put up with unrecognized values in both fields, so replace the exception with a default case.